**Troubleshooting: 429 errors after a traffic spike on the Claude API**

*Symptom.* Your service ramps up its Claude API traffic quickly, and requests begin failing with status 429 and the error type `rate_limit_error`. A runbook written in early 2025 says to expect 529 in this situation.

*Likely cause.* The API has acceleration limits, which can be triggered by a sharp increase in usage. As of August 11, 2025, some customers see 429 (`rate_limit_error`) responses in that case. Similar spikes used to produce 529 (`overloaded_error`) responses, so the runbook reflects the earlier behavior.

*What to check.*

1. Open the Usage page in the Console and look at the rate limit charts, available since September 5, 2025. They plot API rate limit usage and caching rates over time, so you can compare the time of the errors with your usage.
2. Record the request ID of each failed call. Since August 19, 2025, it appears directly in the error response body as well as in the `request-id` header, so a log that kept only the body still has it.
3. Confirm that your capacity figures are not stale. Anthropic raised Claude API rate limits for Claude Sonnet 4 on July 17, 2025 and for Claude Opus 4 on July 24, 2025. Customers with usage tier 1–4 rate limits received both increases immediately and did not have to do anything.

*Fix.* Update alerts and error handling so that a surge-related failure is recognized under 429, not only under 529.